Signing keys for an external OIDC identity provider registered with an Anthropic organization can be obtained in three ways: through OIDC discovery, from a JWKS endpoint given by URL, or from JWK objects written inline. Discovery applies when nothing else is chosen. The Anthropic Terraform provider expresses these as `discovery`, `explicit_url` (whose `url` is the endpoint) and `inline` (whose `keys` string carries the JWK objects), all nested under the optional `jwks` attribute of `anthropic_federation_issuer`.